In early October 2025, a warehouse robotics startup was choosing a model for an agent that reads failing simulation logs, edits control code, and works through many steps before reporting back. The team wanted the Claude model that Anthropic then rated highest for that kind of work.

Claude Sonnet 4.5 was the match at that point. It launched on September 29, 2025, described as Anthropic's best model for complex agents and coding, with the highest intelligence across most tasks. The startup's project was both a complex agent and a coding task, so the description fit directly.

That ranking belongs to its date. Later launches followed, including Claude Opus 4.5 on November 24, 2025, and Claude Sonnet 4.6 on February 17, 2026, so a team choosing afterward would compare Claude Sonnet 4.5 against newer models.